**I assumed Claude Code would refuse to start if my Bedrock account can't reach its default model. Is that what happens?**

It doesn't stop there. When the built-in default model is unavailable on Amazon Bedrock, Claude Code falls back at startup to an earlier model or a lower-tier one. Your session can therefore run on a model other than the default without you having picked it.

The fallback covers a missing default, but it doesn't give you a say in which version people use or when that changes. Pinning does: set the `ANTHROPIC_DEFAULT_*_MODEL` environment variables, such as `ANTHROPIC_DEFAULT_OPUS_MODEL`, to specific Bedrock model IDs, and you control when your users move to a new model. Pinning is recommended whenever you deploy to multiple users.